"I had to write three times before anyone fixed it," reads a review of a sewing-machine manufacturer's support desk. The company recently began routing tickets with Claude, and its developer wants to know how often one exchange is enough.

First-contact resolution rate captures this. It is the percentage of tickets resolved during the first interaction with the customer. A high rate points to two things together: efficient routing and well-prepared support teams.

To track it, the developer counts tickets resolved in the first interaction and divides by all tickets. Industry benchmarks typically fall between 70 and 75 percent, while top performers achieve 80 percent or higher. With 400 tickets in a month, the typical range corresponds to 280 to 300 resolved on first contact, and the top tier starts at 320. The metric is useful whether or not an LLM does the routing.